# Design note: why MCP tool definitions affect Claude Code's prompt cache

The API's prompt cache matches the beginning of a request exactly, and Claude Code places tool definitions in the system prompt layer at that beginning. If the set of definitions in the request changes from one turn to the next, the cache invalidates. The advisor tool avoids this because its definition comes after the cache breakpoint, so `/advisor` can be enabled or disabled with the cached prefix untouched.

MCP servers supply tools, so their effect depends on how those tools are loaded.

**Deferred loading.** Tool search defers a session's MCP tools and is the default on supported models. Claude Code holds on to the tool list from the conversation's first request for the entire conversation. Servers can then connect or disconnect mid-session without disturbing cached content. A server that completes its connection after the first request provides deferred definitions, which Claude loads on demand.

**Upfront loading.** When tool search is off or unavailable, for example on Google Cloud's Agent Platform models earlier than Opus 4.5, Sonnet 4.5, and Haiku 4.5, definitions go into the prefix. Additions invalidate the cache, whether a server connects or a dynamic tool update adds tools. Deliberate removals invalidate it too, such as a deny rule or disabling the tool's server in `/mcp`.

**Resumed conversations.** Upfront loading raises a timing problem on resume, because a server may still be connecting when the first request goes out. Claude Code handles this with the transcript. If the transcript recorded that server's tool definitions, the first request carries them as recorded, and nothing changes when the server finishes connecting with the same tools.